Humach is a customer experience (CX) solutions provider whose name stands for "humans + machines." Anthropic's Claude customer case study describes it as having worked in customer experience solutions for over 35 years. The company uses Claude in Amazon Bedrock, the AWS service that gives access to large language models, to power two kinds of help: AI-assisted agents and digital workers. These handle customer interactions across multiple channels.